# Sign-Off Checklist for a Claude API Latency Search

Use this list when a measured latency search is ready to hand over. Such a search compares speed changes for a Claude API workload on an eval and ends with two results: the fastest eligible setup costing no more per task than the baseline (the current setup), and the fastest eligible setup within the cost limit.

**Evidence**
- [ ] Each result has three full passes over the eval, and the baseline has three as well.
- [ ] The final re-run is counted among those three.
- [ ] Passes that removed kept changes were credited to every configuration that ran in them.

**Comparison**
- [ ] Both results, their ties and the baseline sit side by side.
- [ ] Each shows seconds at the chosen percentile, quality, cost per task and its count of full passes.
- [ ] The second wait (a wait tracked besides the chosen one) is shown if the workload has one.

**Ground not covered**
- [ ] Levers not tried, configurations not run and combinations not crossed are listed, whatever ended the search.
- [ ] Every such item has an expected size and a cost to test.
- [ ] If the baseline is both results, the finding says "no changes recommended".

**Code**
- [ ] Settings under test stayed in the test runner or behind a flag throughout the search.
- [ ] The chosen result's changes are uncommitted edits made one change at a time, or a patch file each if the user is away.
- [ ] Nothing is committed until the user says so.
- [ ] The offer to commit the report and the timing code includes "don't commit" as an option.

**After cutover**
- [ ] The production timing logs have been checked at the chosen percentile.